Database Connection & Discovery is the first phase of Bootstrap Mode in the data-context-extractor skill from Anthropic's Data Analyst plugin. The skill tells Claude to ask "What data warehouse are you using?", with BigQuery, Snowflake, PostgreSQL/Redshift and Databricks as common answers, and to connect through the query and schema tools it calls `~~data warehouse`. If that is unclear, Claude checks which MCP tools the current session offers. It then lists the datasets or schemas, asks which 3-5 tables analysts query most often, and pulls schema details for those tables.